**I assume I'll have to write the dependency parser for the Claude Code Migration Kit from nothing. Is that right?**

No. The kit ships three starter scripts that already implement the contract described in its dependency-map prompt, `prompts/01-dependency-map.md`:

```
scripts/depmap_python.py
scripts/depmap_ts.mjs
scripts/depmap_c.py
```

The prompt's advice is to adapt one of them instead of writing a script from scratch. The contract they implement calls for a deterministic script that parses your imports, include directives or build files and emits one dependency edge per line, covering in-repo files only. The resulting dependency map is the file that orders all the work in the migration.